A chart that refuses IPv6 ranges and sandboxes that get cut off are both avoidable in a Kubernetes upgrade of self-hosted Claude Managed Agents from 0.17.0 or earlier. For the first, strip IPv6 entries from `egress.gateway.internalCIDRs`, and verify that your server, DNS, and the Kubernetes API are reachable from the egress gateway without relying on the list. The second comes from the gateway exhausting its memory. When the sandbox values file allows under `1Gi`, or the upgrade uses `--reuse-values`, put `1Gi` in `egress.gateway.resources.limits.memory`.